**Q: New here. We care about how soon users of our Claude app see text appear, and we occasionally hit retries. How should my eval rows record time?**

Each result row has a `latency_s` field, and its value follows the wait you chose to optimize. For a first-token metric like yours, record the first call's value for that task. If the goal were time to finish, you would record the whole task's seconds instead.

Retries need extra care. The `latency_s` produced by the hill-climb runner scaffold leaves out retry waits and failed attempts. When retries may be part of the slow tail, meaning the slowest tasks in the distribution, record those waits and failed attempts separately.